Between shifts, a restaurant manager skims Claude's staffing advice on her phone. If there is something worth questioning, she wants to copy it and send it back without rewording.

The discernment-nudge skill from Anthropic's anthropics/skills repository shapes its follow-up questions, called the "nudge," with that use in mind. It tells Claude to phrase each prompt as something the user could ask verbatim: first person, conversational, and in question form. Each prompt should stay under about 120 characters so it reads at a glance. One of the skill's own examples shows the voice: "I didn't mention my state — does the security-deposit rule change by jurisdiction?" The "I" in that sentence is the user speaking, so the manager could send a prompt written this way straight back to Claude as her next message.